**Q: We use a third-party provider with telemetry off. After a long conversation gets compacted, does Claude lose track of its MCP tools?**

Claude Code 2.1.337 (December 4, 2026) improved exactly this case. The release targeted MCP tool calls made after compaction in these setups: sessions on third-party providers, sessions with telemetry turned off, and sessions with feature flags turned off. With the improvement, Claude knew which tools it had loaded and could load them again after the compaction.

Your setup matches two of those conditions, and any one of them is enough for the improvement to be relevant. If MCP tool calls give you trouble after compaction, run `claude --version` and compare your version with 2.1.337.